The access log on a robotics lab's new screening server stays empty, even though the developer can see two switches already turned on in the claude.ai settings. This is expected with Inference hooks, the Claude Enterprise feature that holds traffic for an allow or deny verdict from the organization's own AI security server.

Four switches choose what is sent. **Check prompts and tool calls** and **Validate tool calls** start on. **Check files**, which is in beta, and **Send file content** start off. All four sit beneath a main control, **Enforce verdicts**, and while that control is off, none of them sends anything and the server is never contacted.

To get traffic flowing, an Owner or Primary owner turns on **Enforce verdicts** on the Inference hooks settings page and confirms. With the defaults, the lab's server then receives prompts and tool calls, but no files.